Two days before a product launch, a localization project manager learns that three help pages were left out of the translation batch and one obsolete page was included by mistake. She also needs to give the go-ahead so translators can start, and she wants to see what happened to the batch last week.

In Smartling, such a batch of content sent for translation is a job. The Smartling MCP server, offered as a plugin in the Claude marketplace, lets users create, monitor and manage translation jobs from their AI assistant. Its listing names the specific actions: adding or removing content, authorizing work and reviewing job history. So she can add the three missing pages, remove the obsolete one, authorize the work and read through the job's history, all within her conversation with Claude.